**Q: A friend said the AllTrails plugin for Claude only draws on about 50,000 trails. Is that right?**

That figure is too low by a factor of ten compared with what the listing states. The AllTrails listing in the Claude marketplace says the platform has more than 500,000 curated trails. Those trails come with reviews, photos and ratings, which the listing attributes to a community of over 90 million trail-goers. The same listing describes AllTrails as "the world's most popular and trusted outdoor exploration platform." That description and both numbers are claims made in the listing, and they describe AllTrails as a platform: more than 500,000 trails and more than 90 million community members.